# Quick reference: removing or swapping the key on one request in Go, PHP, and Ruby

The Anthropic SDKs for Claude API version `2026-10-21` carry the API key in the `Authorization` header as a bearer value. Removing `X-Api-Key` from a request therefore leaves the key in place. The table pairs each old removal idiom with its replacement.

| SDK | No longer keeps the key off | Use instead |
|---|---|---|
| Go | `option.WithHeaderDel("X-Api-Key")` | `option.WithHeaderDel("Authorization")` |
| PHP | `'extraHeaders' => ['X-Api-Key' => null]` | `Authorization` set to `null` |
| Ruby | `extra_headers: {"x-api-key" => nil}` | `"authorization"` set to `nil` |

A PHP application that removed the key for the whole client should remove `Authorization` in a middleware.

To substitute another key for one request:

| SDK | How to send another key |
|---|---|
| Go | `option.WithAPIKey(otherKey)` |
| PHP | `Authorization` set to `"Bearer {$otherKey}"` |
| Ruby | `"authorization"` set to `"Bearer #{other_key}"`, not `"x-api-key"` |

In Go and PHP, putting the other key in `X-Api-Key` sends it alongside the client's key.

## When not to apply the first table

Check why the old code removed `X-Api-Key`. If the goal was a request with no credential, convert it as shown. If the goal was a request that sent only an authentication token, delete the code. The token travels in `Authorization`, so the converted line would strip the token itself.

After deleting it, confirm that the client's single credential really is the token. When code passes no credential and the environment sets both `ANTHROPIC_API_KEY` and `ANTHROPIC_AUTH_TOKEN`, the client picks the key.